**Case study: restarting an Agent Skill that documented guesses**

Consider a developer who wants an Agent Skill for sales analysis. (A Skill supplies Claude with instructions in a `SKILL.md` file.) On the first attempt she writes pages of guidance covering every requirement she can anticipate. She then has no way to say whether the pages help, and some of those requirements might never materialize.

Her second attempt follows evaluation-driven development, which creates evaluations before extensive documentation.

1. **Gaps.** She runs Claude on representative sales tasks with no Skill and writes down each specific failure and each piece of missing context.
2. **Evaluations.** She builds three scenarios that test those gaps.
3. **Baseline.** She measures how Claude performs without the Skill.
4. **Minimal instructions.** She includes only enough content to address the gaps and pass the evaluations.
5. **Iteration.** She runs the evaluations, compares against the baseline, and refines.

For the drafting she works with Claude A, the instance that helps design a Skill's instructions. Drafts from Claude A get a conciseness review for unnecessary explanations. Finding a definition of a common metric, she replies: "Remove the explanation about what win rate means - Claude already knows that."

Later changes come from watching Claude B, an instance with the Skill loaded. Three contributions combine in this loop. She provides the domain expertise, Claude A identifies what the agent needs, and Claude B reveals gaps through real usage. Each refinement rests on observed behavior rather than assumptions.